# How to create a cloud environment and start a Managed Agents session in Python

Claude Managed Agents (beta, header `managed-agents-2026-04-01`) runs an agent inside a sandbox, and an *environment* is the stored configuration for that sandbox. These steps use the Python SDK and assume a `client` and an existing `agent`.

**1. Create the environment.**

```python
environment = client.beta.environments.create(
    name="python-dev",
    config={
        "type": "cloud",
        "networking": {"type": "limited", "allow_package_managers": True},
    },
)

print(f"Environment ID: {environment.id}")
```

Pick a `name` that is descriptive and that no other environment of yours uses, so you can recognize it later.

**2. Check the network settings.** The `limited` mode confines outbound traffic, and `allow_package_managers` opens the package registries and code hosts. If the sandbox needs some other host, list it in `allowed_hosts` inside `networking`. Always write the `networking` block out. When an API create request leaves it off, the environment becomes `unrestricted`. The creation form in the Claude Console begins from the opposite position, with **Limited** chosen and nothing further permitted.

**3. Start a session.** Supply the environment's ID, which is a string:

```python
session = client.beta.sessions.create(
    agent=agent.id,
    environment_id=environment.id,
)
```

**4. Reuse the ID for later sessions.** Step 1 happens once. For the second, third or later session, repeat only step 3 with the same `environment.id`. Sharing the environment does not mean sharing a container: every session is handed its own isolated sandbox, a new Linux container.